**Preflight Checklist Before Opening a Vendor's Application Link**

Use this list when a software vendor whose product runs on Claude has asked your company to apply for zero data retention or Enterprise Frontier Safeguards (EFS, in beta). The link leads to the Verification Portal, Anthropic's site for program applications, where the vendor appears as a "platform" or "partner".

**Eligibility and timing**
- [ ] We are an established organization that public records can verify.
- [ ] Our schedule allows several weeks for Anthropic's review.

**Access**
- [ ] The applicant is Organization Admin in our organization on the Claude API. Individual accounts can't apply.
- [ ] The applicant is also Organization Admin in every organization already linked to ours in the portal.
- [ ] The applicant signs in with a work email address on our domain.
- [ ] A government ID and a selfie are ready, unless the applicant has already verified identity in the portal.

**Requests to other teams (send these early, since most answers come from them)**
- [ ] Legal has supplied the legal name and addresses, the registration country, number and date, and the majority owner with any record of ownership.
- [ ] Finance has supplied one or more publicly available figures with a source: revenue, valuation, funding raised or number of employees.
- [ ] Cloud admins have listed IDs for our other Claude organizations, AWS accounts, Google Cloud projects and Azure subscriptions that use Claude. Google Cloud entries are project numbers.
- [ ] Product has said whether outsiders use a product we built on Claude and whether they can prompt the model, and has sent a link with a short description.
- [ ] Security has named a contact on our email domain who can be reached 24/7.

Universities and public bodies supply a different set of details.